Skills over MCP is Anthropic's beta feature, announced November 24, 2026, that lets an MCP server deliver skills alongside its tools. Its starting state depends on the plan. On Pro, Max, and Ultra plans it is on by default. For Team and Enterprise members who sign in with /login, it is off until an admin, specifically an Owner, turns it on.